**Q: Even though Sora 2 is supposed to have cleaner audio, I figure I still need to tell it not to add music in my QuickDesign prompts. True? And what about captions?**

True. The QuickDesign skill in the anthropics/claude-plugins-community repository notes that Sora 2 Image-to-Video (`sora2-i2v`) has native audio with a less aggressive music bed than Seedance, another QuickDesign video model, but that Sora 2 can still layer music in. The skill says to keep the line `No music score.` in the prompt.

Captions need the same care, because Sora 2 hallucinates subtitles just as Seedance does. The fix is to add `No subtitles or on-screen text.` In the skill's prompt skeleton, both instructions share one line:

```
No music score. No subtitles or on-screen text.
```